**Q: CodeRabbit's planning agent: what does it do before coding starts?**

It does two things. First, the planning agent decomposes an issue into a structured plan. Second, it validates that plan, and the handoff to coding agents comes after the validation. The planning agent is part of the orchestration layer that CodeRabbit built on Claude, which is meant to reduce mismatches between what a developer meant and what an agent builds. How this decomposition and validation work is one of the listed topics of "Plan First, Ship Faster: How CodeRabbit Built Agent Orchestration on Claude," an on-demand webinar on claude.com featuring David Loker, VP of AI at CodeRabbit.